**Q: One slow MCP server, several quick ones. Can I set a request timeout for just the slow one in the TypeScript Agent SDK?**

Yes, from version 0.3.198. That release of the Claude Agent SDK for TypeScript added a per-server `request_timeout_ms` option to the `mcp_set_servers` control request. MCP is the Model Context Protocol, and `mcp_set_servers` is the control request that sets a session's MCP servers.

Because `request_timeout_ms` is set per server, you can give your slow server its own request timeout, in milliseconds as the name indicates, without applying that same value to the quick ones. Put the option on the slow server in the `mcp_set_servers` request, and make sure that the SDK is at 0.3.198 or later.